"Start the old server" is the step of a self-hosted Claude Managed Agents database restore that brings up the server of the release that the backup came from, while leaving its sandboxes stopped. Running the server alone lets you correct the restored records first, such as re-archiving agents or revoking environment keys again. The sandboxes start in a later step. Releases earlier than 0.16.0 have earlier service and command names, so if the old release predates 0.16.0, use those names from this step onward.